In code review, a teammate notices that the handler behind a car-wash chain's "dispute my charge" button defines a brand-new assistant on each click. With Claude Managed Agents this is a mistake. Agents are persistent objects, created once and then referenced by ID, so `client.beta.agents.create` does not belong in the request path.

The fix in the TypeScript SDK moves the create call into a setup step that runs once and stores the agent ID it returns. The click handler keeps only the session call, and every later `client.beta.sessions.create` receives the stored ID:

```typescript
// request path: storedAgentId and storedEnvironmentId were saved during setup
const session = await client.beta.sessions.create({
  agent: storedAgentId,
  environment_id: storedEnvironmentId,
  async_tools: { type: "enabled" },
});
```

The recommended form of that setup step is a version-controlled agent file synced with the `ant` CLI's `ant apply` command.